Amara is designing a table for an internal dashboard that shows every time her publishing company's Claude agents were started. Before writing the schema, she needs to know which columns the data can fill.

Her data comes from List Deployment Runs (`GET /v1/deployment_runs`), a Claude API endpoint in the Managed Agents beta (header `anthropic-beta: managed-agents-2026-04-01`). Every item in the response's `data` array has eight fields:

- `id`: the run's unique identifier (`drun_...`)
- `agent`: a snapshot of the agent at fire time
- `created_at`: when the run record was persisted
- `deployment_id`: the deployment that produced the run
- `error`: populated on creation failure, otherwise null
- `session_id`: populated on success, otherwise null
- `trigger_context`: what triggered the run
- `type`: `"deployment_run"`

Amara makes the `error` and `session_id` columns nullable, since exactly one of them is non-null in any run.